Picture sending one internal service over first and leaving the customer-facing application where it is. That staged approach works because your existing Anthropic organization and the new Claude Platform on AWS organization are independent and serve traffic in parallel. The production step deserves a rate limit check beforehand, with any increase requested through the Claude Console, because newly created organizations begin at a level called the Start tier.